# How to list a workspace's rate limits with curl

This procedure uses the Claude API's beta List Workspace Rate Limits endpoint, `GET /v1/organizations/workspaces/{workspace_id}/rate_limits`.

**1. Make the basic request.** Put the ID of the workspace whose limits you want in the path, here through `$WORKSPACE_ID`:

```bash
curl https://api.anthropic.com/v1/organizations/workspaces/$WORKSPACE_ID/rate_limits \
    -H 'anthropic-version: 2026-10-21' \
    -H "Authorization: Bearer $ANTHROPIC_API_KEY"
```

The `anthropic-version` header is optional for this endpoint. Because the request has no `limit` parameter, all matching entries arrive in one page and `next_page` is `null`.

**2. Narrow the result to one kind of group.** Rate limits are reported per group, and the optional `group_type` query parameter filters by the group's type. It accepts `batch`, `files`, `model_group`, `skills`, `token_count` or `web_search`.

**3. Cap the page size if you want smaller responses.** The optional `limit` parameter is the maximum number of items per page, and it accepts `1` through `1000`:

```bash
curl "https://api.anthropic.com/v1/organizations/workspaces/$WORKSPACE_ID/rate_limits?group_type=model_group&limit=20" \
    -H 'anthropic-version: 2026-10-21' \
    -H "Authorization: Bearer $ANTHROPIC_API_KEY"
```

**4. Fetch the rest.** If `limit` cut the result short, the response's `next_page` field holds an opaque cursor. Send that string back as the `page` query parameter:

```bash
curl -G "https://api.anthropic.com/v1/organizations/workspaces/$WORKSPACE_ID/rate_limits" \
    --data-urlencode "group_type=model_group" \
    --data-urlencode "limit=20" \
    --data-urlencode "page=$NEXT_PAGE" \
    -H 'anthropic-version: 2026-10-21' \
    -H "Authorization: Bearer $ANTHROPIC_API_KEY"
```

Repeat step 4 with each new cursor. A response whose `next_page` is `null` is the last one, since no entries remain beyond it.